**Q: Does Claude Code have a shell-style reverse search? And can it find a prompt I wrote in a different repo?**

Yes to both. In the classic renderer (that is, when you aren't using fullscreen rendering), `Ctrl+R` activates an inline reverse search of your history. Type some text you remember, and the current match shows up right in the prompt input. Each further press of `Ctrl+R` moves on to an older match.

The scope of this inline search is always prompts from all projects, so something you typed in another repository can turn up. That differs from Up-arrow recall, which reaches past sessions of the same project. In fullscreen rendering, `Ctrl+R` opens a search dialog instead, where the scope can be changed.